**A capture moved to a separate test organization teaches nothing**

A company records production conversations on Claude Sonnet 5.5, then replays them from a different organization that it keeps for experiments. The replay is meant to show whether the application edits history in ways that invalidate thinking blocks, but it comes back undiagnosed and says nothing on that question. The Claude API gives diagnosis detail only for blocks that the calling organization created. Isolation from production is better achieved inside the original organization, using a dedicated API key or workspace there.